By Thursday, a marketing manager named Lena has nearly spent her week's allowance on her paid Claude plan. Her idea is to pick a different model from the menu and get a fresh week's worth there. Switching won't do that, because Claude's weekly limits apply across all models. The model she chats with does affect how much usage she consumes, but the weekly limit covers her use of every model. There is one more detail if she works with Fable: some plans also have a separate weekly limit for Fable, in addition to the limit across all models. Not every plan has it. Lena can see when her week resets by opening Settings > Usage in Claude.